**Hosted service refuses a files beta that works on your own server**

Code that handles files on a self-hosted Claude Managed Agents server can run into a refusal if it sends the same betas to the hosted service. The two differ on one value: the self-hosted server, where the Files API is in preview, returns a `400` error for file requests lacking it, while the hosted service won't accept it. That value is `self-hosted-files-2026-12-09`, so restrict it to calls aimed at your server.